**Q: Just checking: Shahboz Ibragimov's agents on Claude Managed Agents keep running even when his laptop is shut?**

A: They do. Ibragimov, a business development representative on Anthropic's Japan team, wrote in October 2026 that the agents run on their schedule whether or not his laptop is open, and even when it is offline. On Claude Managed Agents the schedule is part of each agent's deployment. He could schedule skills in Claude as well, but each of those schedules was a task set up in his own app. With Managed Agents he sets the cadence and timezone in the Console, next to the deployed agent's instructions and tools, and he has no cron jobs to maintain on the side.